**zoomapps-texteditor-vuejs**

The repository zoomapps-texteditor-vuejs, at https://github.com/zoom/zoomapps-texteditor-vuejs, is the sample app that the Collaborative Apps guide of the Zoom plugin points to. That guide belongs to Anthropic's knowledge-work-plugins repository and covers Zoom Apps in which multiple meeting participants share state at the same time. The link appears among the guide's detailed guides, next to entries on Collaborate Mode, App Communication and Breakout Rooms.